Tier 2, Should-Haves (Strong Preferences), is the middle level of the Negotiation Priority Framework that the `/review-contract` skill uses to organize redlines. The skill is in the Legal plugin of Anthropic's knowledge-work-plugins repository. Tier 2 issues materially affect risk but have negotiation room. The four listed are liability cap adjustments within range, indemnification scope and mutuality, termination flexibility, and audit and compliance rights.